**The `description` field of a Claude Code subagent**

The `description` in a Claude Code subagent's definition is what Claude uses to decide when to delegate a task to it. Write each one specifically enough that it singles out one subagent, so that work routes to the right place:

```yaml
description: Debugging specialist for errors, test failures, and unexpected behavior. Use proactively when encountering any issues.
```

Keep the combined set within the 15,000-token description budget. When the descriptions of your non-built-in subagents together exceed that figure, Claude Code shows a warning.